Yuki, an Owner of her agency's Claude organization, has typed in a name and the hostname of the agency's self-hosted GitHub. She has a password manager open, ready to copy whatever IDs and keys come next back into Claude.

In Claude Code's guided setup for GitHub Enterprise Server (GHES), available for Team and Enterprise plans, there is nothing to copy. The remaining flow for creating the app runs like this:

1. She clicks **Continue to GitHub Enterprise**, and her browser redirects to the GHES instance with a pre-filled app manifest, the definition of the GitHub App.
2. She reviews the configuration and clicks **Create GitHub App**.
3. GHES redirects her back to Claude, with the app credentials stored automatically.

If her environment blocked the redirect flow, she would use the manual setup instead.